`--release-idle-session-min` does not end a Claude Code self-hosted session for good. A session that the runner released for being idle resumes when its next message arrives. What it loses is any work it hadn't pushed, because the resumed session starts without it. The flag is set on runners, the processes that execute cloud sessions inside your network, and takes the allowed idle time in minutes. Self-hosted environments are in public beta on Team and Enterprise plans.